`agent.custom_tool_use` is the Claude Managed Agents event that signals a call to a custom tool, meaning a tool that the client runs. It carries the tool's `name`, its `input`, and an `evaluated_permission` of `allow`, `ask` or `deny`. A client's event loop picks its handling of each call from that permission. In TypeScript, on a stream from `client.beta.sessions.events.stream`:

```typescript
if (event.type === "agent.custom_tool_use") {
  switch (event.evaluated_permission) {
    case "allow": // run the tool, send the result
      break;
    case "ask": // get a decision first
      break;
    // deny: do nothing
  }
}
```